**Shipping automations without leaving Claude**

"Create, test, and ship apps, agents, and automations on Tines 3B without leaving Claude" is how one Claude marketplace listing states its purpose. The work is done in conversation: Claude operates directly in the user's 3B tenant, building, running, and shipping workflows and managing the surrounding workspace. The integration that makes this possible is the Tines 3B connector.